**Bringing existing OpenID Connect code to signing in with Claude: questions and answers**

Teams with a working OpenID Connect login usually ask how much of it carries over. These answers describe signing in with Claude as a Beta Service, so endpoints, parameters and behavior can still change.

*Which standards apply?*
OpenID Connect Core 1.0 governs the sign-in flow and the ID token, the signed JWT that identifies the person. The discovery document follows OpenID Connect Discovery 1.0. Pushed authorization requests (RFC 9126) are available, and using them is optional.

*Where does Claude depart from those standards?*
There are two known exceptions. OpenID Connect defaults to RS256 signatures, while Claude's ID tokens default to ES256 unless the app is switched to RS256 in the Claude Console. An app also can't require the person to sign in again.

*Can one validation routine handle every ID token?*
Not if it always checks `nonce`. A refresh yields an ID token only when `openid` is among its scopes, and that token keeps the same `sub` while omitting `nonce`, `auth_time`, `email_verified` and `amr`. Skip the `nonce` check for it.

*Does a refreshed token without `email_verified` mean that the address is unverified?*
The absence says nothing either way. When the refresh's scopes include `email`, the token reports the address that the account has now, without indicating whether it is verified.

*How does an app keep a verified flag accurate?*
Each time the person signs in to the app, it saves the address along with whether `email_verified` appeared in the ID token. Following a refresh, it compares the saved address with the new one. A match keeps the status from sign-in, and a changed address counts as unverified.